**Managing relaunch and re-check keys from the console on proxied devices**

Some administrators want the relaunch window and re-check settings (`relaunchEnforcementHours` and `configRecheckIntervalMinutes`) to stay in the Enterprise Admin Console, even for Claude Desktop devices whose managed profile must carry the network proxy keys. A profile with just those proxy keys defeats this, because the device then uses the 24-hour relaunch default. One extra key in the macOS configuration profile, Windows registry policy, or Linux managed settings file solves it, with the consequence that the device accepts sign-in only to your organization. That key is `forceLoginOrgUUID`.